A matter that has never been through intake has had no conflicts check and has no workspace, so there is no `history.md` to receive an entry. For that reason Claude is instructed to refuse an update whenever the matter's slug is absent from `_log.yaml`. The scripted refusal includes the line "Run `/litigation-legal:matter-intake` first so the conflicts check runs and the matter workspace exists." This rule is the conflicts gate, described as unbypassable, in the `matter-update` skill of the litigation-legal plugin in anthropics/claude-for-legal.